**Does a Managed Agents budget cut the model off halfway through a response when the money runs out?**

No. In Claude Managed Agents (beta), the session budget is enforced between model requests and never mid-request. Before each model request, the platform checks the list cost consumed so far, meaning usage priced at public list rates. Once that total reaches the cap, every thread pauses before its next request. The request that pushed the total over was admitted while the session was still under the cap, so it runs to completion.

The paused session's `list_cost` consequently reads at or slightly past `max_list_cost`. A session capped at `"50"` (50 cents) can pause showing `"53"`, which is expected behavior and not a billing error.